Tagging an auction house's back catalog takes all night, yet the pod's identity token is configured to last ten minutes. The developer is considering restarting the Kubernetes pod on a timer so that it always has a valid one.

No restarts are needed with Workload Identity Federation (WIF) for the Claude API. The Kubernetes `serviceAccountToken` projection writes a fresh JSON Web Token to the mount path and rotates it before `expirationSeconds` elapses:

```yaml
- serviceAccountToken:
    audience: https://api.anthropic.com
    expirationSeconds: 600
    path: token
```

With the federation environment variables set, the Anthropic SDK reads the token from disk on every exchange and refreshes the Anthropic access token automatically.

The developer's job is to choose these values to suit the federation rule, the Anthropic-side resource that matches incoming tokens. The projected token's audience and lifetime must be the ones that rule expects.